A moving company's dispatch service crashes now and then with a missing-key error. Its truck-availability tool is marked for use from Claude's scripts, so the handler assumes every call names the script run behind it. One call did not.

The tool uses programmatic tool calling on the Claude API with `claude-opus-5-5` and carries `"allowed_callers": ["code_execution_20260120"]`. That value guides Claude to call the tool only from within code execution (tool version `code_execution_20260120` or later). It is strong guidance, but the API does not hard-block direct calls, and the field is not a security boundary. A direct `tool_use` can still arrive, with this `caller`:

```json
{"type": "direct"}
```

That object has no `tool_id`. The handler should check `caller.type` first and be ready to process a direct call for any tool it defines. Rules about which actions are permitted belong in the dispatch service's own code.